**I want to alter what gets sent in one spot and swap what comes back in another. Two separate middleware, or one?**

One Anthropic SDK middleware can do both. The call to the next handler, which is `call_next(request)` in Python, splits the function into an outbound half and an inbound half.

```python
def my_middleware(request, call_next):
    # Way out: inspect or replace the request
    response = call_next(request)
    # Way back: inspect or replace the response
    return response
```

Whatever precedes that call runs before the request is forwarded, so request changes belong there. Whatever follows it runs once the response has come back, so response handling belongs there. The function then returns either the response from the call or a replacement for it.